# How an MCP App asks Claude to act

An MCP App is an interactive UI that an MCP server adds to Claude. Each rendered instance of that UI in Claude is called a view. Once an app renders in Claude, its view can send Claude a message when the user does something in the app that needs Claude's help. In a shopping list app, for instance, a user might click a button that asks Claude to plan dinners from the items on the list.

The mechanism is a single method from the MCP Apps SDK, `app.sendMessage`, called in the view's script. It takes two fields: `role`, which is set to `"user"`, and `content`, which carries the message as `text` blocks. On Claude's side, the call arrives as a `ui/message` request.

Sending a message doesn't by itself make Claude act on it, because Claude needs the user's agreement first. If the user has already agreed to this app's messages, that requirement is met. If not, Claude does one of two things after it accepts the message:

1. It asks the user to allow the message.
2. It puts the text in the user's message box, and the user agrees by sending it themselves.

Two details apply to the message box. When Claude fills the box with text from a view, a caution can appear above it, opening with the words "Use caution before running this prompt." And if the user has already started a draft in the box, Claude leaves that draft in place unless the user agrees to replace it.